Account records at a brewery-operations platform hold taproom brand names and a billing email, nothing more. An engineer must work out which breweries Anthropic considers eligible for the company's planned no-retention tier and assumes the records get uploaded somewhere.

One way to check needs no upload. For zero data retention (ZDR) on Claude Platform, a company can test its end customers against Anthropic's criteria by matching them with Anthropic's eligibility list on its own systems. The list is a confidential CSV file, available after the company accepts the **Platform Zero Data Retention terms**. The preparation is a list of end customers that holds two fields for each company: its legal name and its primary domain. The engineer should add both to the brewery records, since a brand name is not necessarily the legal name. A brewery found on the list also needs a direct agreement with the platform.